**Q: I was planning to copy `storefront.py` and `merchant.py` out of the commerce-agents demo to get my HTTP routes. Is that how the scaffold does it?**

No. Under the commerce-builder plugin's `/scaffold-commerce-agent` command, `storefront.py` and `merchant.py` stay in the `anthropics/commerce-agents` reference, since most of each serves the demo web apps. The service writes its own routes. Session start passes the principal (the user or merchant identity) to `SessionStore.start`, which is the line that authentication replaces. Chat streams the turn's `AgentEvent`s through `to_sse`. Memory routes come via `install_memory_routes` in `demo_common/memory.py`. A merchant agent also needs apply and discard routes for its staged changes, written as `change_action` does it.